A vice president at a business software firm is preparing for a quarterly review and needs a view across every channel, covering how many leads came in and what it cost to win customers.

The fitting report type in the `performance-report` skill of Anthropic's Marketing plugin (knowledge-work-plugins repository) is the overall marketing report, a cross-channel summary that can be weekly, monthly or quarterly. The skill lists five items for it: total leads generated, marketing qualified leads (MQLs), pipeline contribution, customer acquisition cost (CAC), and a channel-by-channel summary. Total leads and MQLs address the vice president's question about volume, CAC addresses the cost of winning customers, and the channel-by-channel summary breaks the results out by channel.